**Q: I assumed an app that launches Claude Code could only tighten our policy, never loosen it. Is that wrong?**

Partly. Claude Code does check parent settings, meaning the settings a host app passes at launch, against an allowlist of restrictive keys. The catch is that some keys on that allowlist can grant access. With `parentSettingsBehavior: "merge"` deployed, permission allow rules and sandbox allowlists that the host supplies take effect unless you have set the `allowManaged*Only` locks. What a host can't do is override the deny and ask rules in your administrator policy. Claude Code evaluates those ahead of any allow rule, so they hold whether or not the locks are set.